# How to allow a blocked domain in a Claude Code cloud environment

A cloud environment's allowlist determines which hosts Claude Code cloud sessions and cloud scheduled tasks can reach through the session's network. The **Default** environment is set to **Limited** access with **Allow package managers** checked, which opens the default allowlist: common development domains, container registries, cloud provider APIs, and package registries.

**Confirm the block first.** A `403` or a DNS failure such as `ENOTFOUND` may come from the allowlist, so look for the host in that list. An `HTTP 403` carrying `x-deny-reason: host_not_allowed` is proof of a block, although not every blocked request's `403` includes that header.

**Check that these steps apply to you.** They change one of your own environments. Organizations with the unified HIPAA configuration applied skip them and follow that configuration's separate network access procedure. An organization-shared environment opens read-only in the selector, and an Owner has to edit it from the **Cloud environments** page at https://claude.ai/admin-settings.

**Steps:**

1. Open the environment for editing, either from the cloud scheduled task's form or from the environment selector where you start cloud sessions.
2. In the **Edit cloud environment** dialog, find **Network access** and select **Limited**.
3. Add the blocked domain to **Allowed domains**, with each domain on its own line.
4. Check **Allow package managers** if you want the default allowlist alongside your own domains.
5. Click **Save changes**.

The next run uses the updated allowlist. If you want unrestricted access, select **Full** in step 2 in place of **Limited**.